Each Claude SDK tool runner (beta) should shorten its history in one way only: either the API summarizes at a token threshold, or your code picks the moment on demand. The two don't combine. If on-demand compaction isn't possible on a runner, check whether its `context_management` holds a `compact_20260112` entry, because that threshold setting blocks it.